**New admin here. A developer asked me to "enable fast mode" in Claude Desktop. What is it, and is there a catch?**

Fast mode makes some Claude models answer significantly faster at the same quality. The catch is price: it costs more per token.

In Claude Desktop on third-party (3P) 20.10192.0 or later, users can turn it on in Code sessions, but only for the models that you mark. You mark a model by setting `supportsFastMode` to `true` on its entry in `inferenceModels`, the list of models that the picker offers:

```json
{ "name": "claude-opus-5", "supportsFastMode": true }
```

Before marking a model, check that your provider offers fast mode for it. The setting works on the Claude API, on Google Cloud's Agent Platform, and through an LLM gateway.